`server_tool_use` and `tool_use` are different blocks in a Claude API response. A `tool_use` block asks the application to run a client tool. `server_tool_use` blocks report which server-executed tools ran on Anthropic's side and what came back. Usually that execution is complete when the response arrives. The main exceptions are a paused loop, marked `pause_turn`, and a turn in which Claude also calls a client tool.